A security reviewer is going through a colleague's newly built service that offers Claude tools over the web. She notices that it accepts requests without checking where they originate, and she wants to know whether that check is optional.

It is required. The service is a remote streamable-HTTP MCP server, and the deployment checklist in the `build-mcp-server` skill of Anthropic's `mcp-server-dev` plugin includes this line: "`Origin` header validated on `/mcp` (spec MUST — DNS rebinding prevention)."

Three things follow from it. The check applies to the `Origin` header. It belongs on `/mcp`, the endpoint that handles the server's MCP requests. And the checklist identifies it as a MUST in the MCP specification, there to prevent DNS rebinding attacks. The reviewer holds the deployment until her colleague adds the validation.